Henrik pairs with colleagues over screen share and keeps his terminal front and center. Whenever Claude Code publishes a new web page from his session, a browser tab opens and takes over the screen. He has been closing it by hand each time.

What he sees is the default behavior of Claude Code artifacts, the live pages Claude Code publishes to a private URL on claude.ai. After an artifact's first publish, Claude prints the URL and the browser opens to the new page. To keep the browser from opening, Henrik sets this variable in his environment:

```text
CLAUDE_CODE_ARTIFACT_AUTO_OPEN=0
```

The setting concerns the automatic opening of the browser. When he does want to look at the page, he can use the URL Claude printed, or press `Ctrl+]` to reopen the session's most recent artifact.